**Managed Agents equivalent of a `role: "system"` message**

*I know the Messages API trick of appending a system message. What's the counterpart in Managed Agents, and how long does it last?*

Send a `system.message` event to the session. The instruction takes effect on that turn and continues through all later turns. The event is how you add system instructions partway through, because the agent's own `system` field cannot change during a session. Managed Agents supports these mid-conversation system messages on select models on the Claude API, Claude Models on Google Cloud (Anthropic managed), and Claude Platform on AWS. Since the instruction persists, word it as something that should still hold several turns later.